# The Hookify Configure Command: Purpose and Opening Steps

Hookify is a plugin in Anthropic's GitHub repository anthropics/claude-plugins-official. It lets a user create hooks by writing lightweight markdown files, called rules, that define a pattern to watch for and a message to show when the pattern matches. One of its commands is defined in `plugins/hookify/commands/configure.md`, and its job is to switch existing rules on or off through an interactive interface.

The command file opens with this frontmatter:

```
---
description: Enable or disable hookify rules interactively
allowed-tools: ["Glob", "Read", "Edit", "AskUserQuestion", "Skill"]
---
```

The `allowed-tools` field names five tools: `Glob`, `Read`, `Edit`, `AskUserQuestion` and `Skill`. Before any other step, the command directs Claude to load the `hookify:writing-rules` skill so that it understands the format of a rule.

Discovery comes next. Claude is told to search with the Glob tool:

```
pattern: ".claude/hookify.*.local.md"
```

Every file that matches is then read, and the `name` and `enabled` fields are taken from its frontmatter. Together these values form a list of rules, each paired with its current state.

A project may have no rules at all. For that situation the command supplies a fixed reply:

```
No hookify rules configured yet. Use `/hookify` to create your first rule.
```

When rules do exist and the user toggles some of them, no restart is required. A rule that has been enabled or disabled takes on its new state immediately, beginning with the next tool use.